# How to test a grader by hand before a model sweep

These four steps come from the grader checks in the `eval-audit-and-sweep` skill's audit checklist, published in Anthropic's cwc-workshops repository on GitHub. The grader is whatever scores a model's output: an exact match, a unit test or an LLM judge. A sweep runs the eval across models and inference settings, and the audit comes before it.

1. **Read prompts next to their graders.** Take a few pairs and confirm that the grader rewards what the prompt requests. Watch for a prompt worded "reach at least threshold X" whose grader accepts only values strictly exceeding X, or one that asks for an explanation while the grader inspects nothing but the final number. Mismatches like these penalise models that follow instructions and reward those that ignore them.

2. **Submit a plausible wrong answer.** For test-based or substring graders, write an answer that looks right but is deliberately incorrect, and verify that it fails. The checklist notes that adding tests to popular code-generation benchmarks, through community efforts, cut several models' scores by double digits, since subtly broken solutions had been slipping through.

3. **Read some failures.** Sample a handful of predictions marked wrong. In many evals a surprising fraction are correct answers that the grader did not recognise. When more than roughly one in ten sampled failures appear to be grader errors, repair the grader first, or the sweep will partly show which model happens to fit its blind spots.

4. **Grade the same pair again.** Run the grader two or three times on one prediction and its expected answer. A result that changes means the eval carries grader variance on top of model variance, a problem especially common with LLM judges. Where the nondeterminism is intentional, measure that variance and report it separately.